**Q: I work across two Claude organizations, and only one has the HIPAA configuration. I ran `/login` to move to the other one, yet WebFetch and `/feedback` are still unavailable. Did the switch fail?**

Leftover restrictions don't mean the login failed. In Claude Code, the HIPAA status persists until Claude Code restarts, so using `/login` to switch to a different organization leaves the HIPAA restrictions in force for the running process. That is why features the configuration turns off, such as the WebFetch tool and `/feedback`, stay off after the switch.

Restart Claude Code to end the status carried over from the first organization. This applies with the HIPAA configuration in either form, the unified one or the earlier one.